A bookkeeper has just linked Claude to her Folder files and hesitates before typing a request. She wonders which of her folders Claude can get to, how reading a file differs from changing it, and whether a mistake can be reversed.

These first-day questions belong to `folder-onboarding`, a skill included in the Folder plugin in the Claude Marketplace. Its subject is starting with Folder, and its topics are the folders the connection reaches, reading or changing, connecting again, guest folders, the apps, and undo.

The skill is meant for two moments in particular: when a person first uses Folder through the plugin, and when a person asks what Folder can reach. The bookkeeper is in both situations, so she can begin by asking Claude what Folder can reach and follow with questions about reading, changing and undo.